**`agent_toolset_20260401` gives a lead agent no MCP servers**

`{"type": "agent_toolset_20260401"}` is an entry in the `tools` list of an agent in Claude Managed Agents (beta). A lead agent whose definition has only that entry can't use a GitHub MCP server that its researcher subagent declares, even though both work in the same session.

```python
tools=[{"type": "agent_toolset_20260401"}]
```

MCP servers are scoped to the agent definition that declares them. The exception is the inline agent, an unsaved agent defined at the moment work is handed out. Having no definition, it takes the MCP servers and tools of the agent that the session runs.